**I'm new to the Claude Compliance API. Can I pull only the events about Smart Reports, plugins and projects, or do I have to fetch everything and sort it myself?**

You can filter on the server. `GET /v1/compliance/activities` takes an optional `activity_types[]` array, which accepts the Smart Reports types (names beginning `claude_insights_`), the plugin types (`claude_plugin_`) and the Claude project types (`claude_project_`). Pass each type's full name:

```
GET /v1/compliance/activities?activity_types[]=claude_project_created
```

One restriction applies: `activity_types[]` cannot be combined with `exclude_activity_types[]`, so a request uses one or the other. A page can hold fewer than `limit` activities while `has_more` is `true`, so keep paging until `has_more` is `false`.